In Anthropic's small-business plugin, the job-post-builder skill's gotchas file sets a precondition for Phase 6, the step where Claude opens DocuSign in Chrome. If the user chose DocuSign delivery in Phase 1, Claude is to collect the candidate's full name and email address beforehand, either in Phase 1 or at the end of Phase 5. It should never enter the browser flow without both fields. The stated reason is that interrupting an open browser session to gather missing data disrupts the automation state and confuses the user.